**Naming models in `fallbacks`**

`fallbacks` accepts a list of at most three entries when a developer wants to choose the models for server-side fallback (Claude Messages API, beta). After a refusal, the API runs the entries in order and stops when one answers. Every listed model must be among the requested model's permitted fallback models. This Python request uses two:

```python
response = client.beta.messages.create(
    model="claude-opus-5-5",
    max_tokens=1024,
    fallbacks=[
        {"model": "claude-opus-5"},
        {"model": "claude-opus-4-8"},
    ],
    messages=[{"role": "user", "content": "How do I prevent buffer overflows in C?"}],
    betas=["server-side-fallback-2026-07-01"],
)
```